A research assistant starts two literature searches, summarizes the faster one and then goes quiet. The slower search completes, but its findings never reach Claude, because the developer's loop exits whenever Claude stops calling tools.

With async tools on the Claude API, where slow custom tool calls are answered as running and completed by late results, Claude can end its turn while a call is still open. It might do so to report on one call or to answer the user. That response has a `stop_reason` of `end_turn` and no tool call, and the work isn't over.

The loop should continue until no call is running:

1. Wait for a running call to have a result. No call to the wait tool needs an answer here.
2. Send the late results in a `user` message.

Claude can then call tools or end its turn again.